**When a Claude export email has been left too long**

A user who opens their Claude export email two days after the link was created will find it expired, because its lifetime is 24 hours from creation. A second click within that window may also fail, as the link may be good for only one use. Downloading immediately avoids both problems. For an expired link, the remedy is to run the data export again, which is not possible when the download link was sent because a personal account closed.